Before a Friday rollout, Devon, a device administrator at a game studio, plans to push a setting that blocks remote sessions on unsandboxed servers. Half the laptops run an old Claude Desktop build, and a Claude apps gateway delivers the configuration.

The setting is `sshHostSandboxUnavailable`, which with the value `refuse` stops Claude Desktop Code sessions over SSH on hosts where the policy's sandbox can't start. Order matters. Devon updates the devices first, using the configuration changelog to find the versions. Earlier versions of Claude Desktop treat sessions as under `warn`, so they would keep running with only a warning, and on Windows and Linux a profile that carries the key can turn off their other settings. He also updates the gateway, since an older Claude apps gateway doesn't start with the key. Only then does he set the key.